**Connecting to Microsoft Foundry from outside AKS, ACI and App Service**

When a Claude apps gateway is hosted somewhere other than AKS, ACI or App Service, it can reach Microsoft Foundry with an API key read from an environment variable. Such a key spans the project and has no automatic rotation. In `gateway.yaml`, an environment reference written between braces needs quotation marks around it. The key goes in `auth.api_key` on the `foundry` upstream, in either layout:

```yaml
    auth: { api_key: "${FOUNDRY_API_KEY}" }   # quoted inside { }
    # OR block style:
    # auth:
    #   api_key: ${FOUNDRY_API_KEY}
```